**Q: I've run CRMs for years, and my guess is that the monday CRM plugin for Claude just answers in chat and leaves me to copy everything into monday by hand. Fair?**

That guess doesn't match what the plugin claims. Its Claude marketplace listing states: "Every skill writes back into monday as a real update, doc, or dashboard." A skill here is one of the jobs the monday CRM plugin performs, such as producing a ranked deal briefing, spinning up a forecast dashboard or turning meeting notes into deal updates. By the listing's account, the write-back applies to all of the skills, and the result lands in monday in one of those three forms. The plugin is built on the official monday MCP connector.